**Where the relay token and session refusals appear in Java**

In the MCP tunnels beta, the relay `token` is a one-time value returned in the response that creates a tunnel, and the `transport` object on Tunnel is read-only. In Managed Agents, a session idle event can report a refusal stop reason and carries `stop_details`, and repository error types are among the session errors. Java support for these items was added on 2026-09-30 in version 2.67.0 of the Anthropic Java SDK.